# Recipe: an activity feed fed by Managed Agents webhooks

**Goal.** Show a timeline such as "session started running" and "session went idle" for Claude Managed Agents sessions, built from the webhooks Anthropic posts to your HTTPS endpoint. Each row needs a label and a time.

**Choose the label.** A delivery has two fields named `type`. The outer one reads `"event"`, so a feed labeled from it would show the same word in every row. The event kind is one level down, in `data.type`, with values such as `"session.status_run_started"` and `"session.status_idled"`. Map those values to your display text.

**Choose the time.** Read `created_at`, a string like `"2026-03-18T14:05:22Z"`. It sits in the outer object beside `type` and `id`, so looking for it under `data` is a mistake. It marks when the event occurred, which is what a timeline should sort by.

**Leave the header clock out of the sort.** The `webhook-timestamp` header tells you when the delivery was attempted. If a row comes from a retried delivery, that header reflects the retry and not the moment the session changed state. It is the right value only for a column such as "delivery attempted at".

**Group the rows.** The resource, organization and workspace IDs are also inside `data`. Group by `data.session_id`, and filter by `data.workspace_id` if the feed is per workspace.

**Before writing a row.** Verify the delivery with `client.beta.webhooks.unwrap()` in the Python SDK, passing the raw request body, and skip any top-level `id` already stored so that retries do not create duplicate rows. The endpoint receives only the event types it is subscribed to in the Console.